**An admin's saved version passed its scan but never went live**

*On our Claude Enterprise plugin, an administrator saved a version in claude.ai and it was waiting on its content scan. Meanwhile my pipeline uploaded a build through the Plugins API, which got served. Will the admin's version still take over?*

Not by itself. A waiting version is one that is stored but unserved, and it is normally served automatically once `content_scan` reads `completed` with `pass` or `warn`. When your API upload became the served version, it canceled that wait. From then on, the admin's version is served only if someone chooses it.

If that version is the one you want, select it with `POST /v1/organizations/plugins/{plugin_id}`. On an organization-owned plugin, doing so pins the plugin permanently.